`client.Messages.Create`, like every other call in the Anthropic C# SDK that reaches the Claude API, sends a request that uses an API version.

```csharp
using Anthropic;
using Anthropic.Models.Messages;

AnthropicClient client = new();

MessageCreateParams parameters = new()
{
    MaxTokens = 1024,
    Messages = [new UserMessageParam { Content = "Hello, Claude" }],
    Model = Model.ClaudeOpus5_6,
};

var message = await client.Messages.Create(parameters);
```

These parameters set a token limit, a message and a model. The API version comes from somewhere else, namely the major version of the installed `Anthropic` package: it is the API version that was current when that major version was released.